Operators deploying an MCP tunnel on Claude Platform (research preview) need a tool that generates certificates, retrieves the tunnel token and later renews the server certificate. How that tool gets launched depends on the deployment: under Helm, hooks and CronJobs in the chart take care of it, while under Docker Compose the command is `docker compose run --rm setup <subcommand>`. The tool is the setup component, packaged in the `mcp-proxy` image as a binary named `setup`.